An engineer inherits a build-fixing agent on Claude Fable 5.1. She suspects that its harness, the code that assembles each request, quietly alters earlier turns, but she can't find where. Such edits fail the Claude API's prefix check, which passes a thinking block only while everything before it is unchanged.

Two methods expose them. The first is to run a session with `prefix_mismatch_behavior: "drop_block"` and log `input_transformations`. The full setting is `thinking.block_binding.prefix_mismatch_behavior`, it requires the `thinking-binding-controls-2026-08-01` beta header, and `"drop_block"` makes the API drop the invalid blocks.

The second is a direct comparison. She captures the exact requests that the harness sends over a few normal turns and confirms that consecutive requests are the same up to the appended turns. Any earlier difference, whether in the system prompt, tools or messages, is an edit.